**What is `blockReadsOutsideWorkingDirectories` meant to protect against? Will it keep our employees from exposing their own files to Claude?**

It won't, because the key doesn't guard against the user. In Claude Desktop, `blockReadsOutsideWorkingDirectories` limits reads outside a Code session's working directories. Those are the session's folder together with any allowed roots you listed in `allowedWorkspaceFolders`.

The threat it addresses is content: a session can read something that steers Claude into the user's files, and the block guards against that. A user can re-open paths in their own Claude Code settings. The key needs Claude Desktop 1.46388.1 or later and works only in sessions running Claude Code v2.1.257 or later.